Asking an owner to describe again a report they defined last month makes a command feel broken faster than anything else, according to one skill in Anthropic's Small Business plugin. For that reason `report-builder`, the skill that creates report packs, looks through its saved definitions before anything else. When it finds the pack, it reruns it with no interview; when it does not, it builds the spec and has the owner confirm it once. This rule is the spec-confirmation gate in `report-pack`.